**Can I see a workspace's geography settings through the Claude API, or is there just one region field somewhere?**

There are three fields, grouped in a `data_residency` object. Call Get Workspace (`GET /v1/organizations/workspaces/{workspace_id}`, in the beta organization workspaces group of the Claude API) and read `data_residency` from the returned Workspace. It contains `allowed_inference_geos`, `default_inference_geo` and `workspace_geo`.

The example response fills them in as follows:

```json
"data_residency": {
  "allowed_inference_geos": "unrestricted",
  "default_inference_geo": "global",
  "workspace_geo": "us"
}
```

In this sample, `allowed_inference_geos` is `"unrestricted"`, `default_inference_geo` is `"global"`, and `workspace_geo` is `"us"`. These are example values, so read the actual settings from the response for your own Workspace.